**Tool results and confirmations sent after a run thread is done**

A tool result or tool confirmation answers a call that a dynamic workflow run's thread is waiting on in Claude Managed Agents (beta). Once the run finishes with that thread, or the run itself ends, the waiting call is void and the server writes no result for it. A tool result sent afterward can be refused with a 400. A late confirmation returns 200, but that status doesn't mean the tool ran. Interrupts work differently: after one, the call might still be waiting for your client's answer.